With async tools on the Claude API, a slow call does not need its final outcome ready when the application replies to Claude. All tool results for one response still go back in a single `user` message, but the entry for the slow call is a running result. The call's actual outcome is delivered afterward, in a later message. This behavior applies when the tools are async.